A developer supporting a legal team adapts a contract review workflow that exports CSV files. He thinks escaping cell contents is a cosmetic step he could skip for speed.

The tabular-review skill in the corporate-legal plugin of Anthropic's claude-for-legal repository says formula injection defense "is not optional." Formula injection means outside text that a spreadsheet reads as a formula. The skill's reasoning is that a spreadsheet the user opens in Excel that triggers a macro or exfiltrates data via DDE is a supply-chain attack on that user. Cells holding text from a document, tool result or user paste get a single-quote prefix so that they display as text instead of executing. CSV output needs one more step: embedded commas, double quotes and newlines must also be escaped with RFC 4180 quoting. He should keep both steps in his export.